The owner of a small hotel asks her back-office assistant to write a message for guests arriving next weekend, then wonders whether it has already gone out. If the assistant is the merchant agent from Anthropic's commerce-agents repository, its marketing-campaigns skill keeps drafting separate from sending. A review of a campaign only reads the figures. A draft, a copy change or a budget move is staged, which means it is held until a person approves it.

Scheduling, sending and spending happen after approval in the host's campaign system, the campaign tool of the business that deploys the agent. The skill tells Claude to say so when it hands a change over. The hotel owner should therefore be told that her pre-arrival message is staged and that scheduling and sending take place in that system once it is approved.